**Using container images that are already on the nodes**

An offshore wind-farm operator has a slow link to shore, so technicians place container images on each cluster node ahead of time. Maintenance-log agents run there on self-hosted Claude Managed Agents 0.16.0, and the upgrade to 0.20.0 is coming.

On Kubernetes with images preloaded on nodes, an upgrade from 0.16.0 or earlier needs `image.pullPolicy` set to `IfNotPresent`. Without it, sandboxes don't start.

```yaml
image:
  pullPolicy: IfNotPresent
```

The setting goes in every sandbox values file, such as `cma-values.yaml`. An operator with several of these files edits each one. During an upgrade, the values files are copied to the new archive's top directory, so the copies used for 0.20.0 are the ones that must carry the setting.